`MessageAccumulator::forMessages()`, `accumulate()` and `message()` form the Claude PHP SDK's pattern for getting the final message from a stream returned by `$client->messages->createStream()`. The first creates the accumulator, the second takes each event in the loop, and the third returns the assembled message. Fields such as `$message->usage->outputTokens` can then be read.

```php
use Anthropic\Lib\Streaming\MessageAccumulator;

$accumulator = MessageAccumulator::forMessages();
foreach ($stream as $event) {
    $accumulator->accumulate($event);
}
if (!$accumulator->isComplete()) {
    throw new RuntimeException('The stream ended early');
}
$message = $accumulator->message();
echo $message->usage->outputTokens, "\n";
```